**Q: I'm new to the anthropic-sdk-rust repository and found a file called REVIEW.md. What is it for, and where would I add a review rule of my own?**

REVIEW.md holds the code-review instructions for the Anthropic SDK for Rust, in Anthropic's anthropic-sdk-rust GitHub repository. It lists what a reviewer should report as "Important", alongside functional bugs, and what a reviewer should not report.

Where an edit goes depends on what it covers. A generator writes most of the file. Rules for reviewing the repository's hand-written code go under the heading "This repository's own rules". A change anywhere else in REVIEW.md belongs in the generator, so those parts are changed there and not by editing the file directly.